**Q: I've been told that every agent built with Anthropic's launch-your-agent skill ends up on a schedule. Mine only runs when a customer submits a form, so do I still need one?**

You don't. launch-your-agent, a Claude Code skill for building on Claude Managed Agents, treats a scheduled deployment (an agent run started by a cron schedule) as the right finale only when the agent's job actually repeats on a clock. Its examples are a weekly digest, a nightly sync and a market-hours poll.

A form submission is an event, not a time of day. For on-demand or event-driven use cases like yours, the skill skips the scheduled deployment and closes with a launch script or webhook trigger instead.